`slack_channel` is one of the settings levels that the `anthropic_beta_claude_tag_slack_channel` data source, part of the public beta Anthropic Terraform provider, can report as the origin of a Claude Tag setting. It appears under both `sources.enabled` and `sources.environment_id`. In each place it carries one read-only string, `slack_channel_id`, which is the channel's identifier and starts with `slch_`.

```text
sources.enabled.slack_channel.slack_channel_id
sources.environment_id.slack_channel.slack_channel_id
```